**Q: My app on Claude Platform forwards whatever Claude writes directly to customers. Does that change how I should write the prompt?**

Yes. With no person between Claude and your customer, nobody checks the reply first, so whatever Claude writes is exactly what the customer receives. Your prompt has to supply what a reviewer would otherwise catch. Tell Claude three things: where the reply goes, how it should look, and what to leave out. Take a dentist's booking app that texts each patient a reminder the day before a visit. Its prompt should say that the reply is a text message sent unchecked, describe the length and formatting that suit a phone, and state whether the treatment name or advice belongs in the message.